**Q: Just checking: the suggestions from skill-creator's Post-hoc Analyzer are aimed at the losing skill, with the most impactful changes prioritized?**

Correct on both counts. After a blind comparison picks a winner between two skills, the Post-hoc Analyzer in Anthropic's skill-creator plugin (`anthropics/claude-plugins-official`) produces actionable suggestions for improving the loser skill. This is step 7 of its process, and it builds on the analysis from the earlier steps.

The suggestions cover specific instruction changes to make, tools or scripts to add or modify, examples to include, and edge cases to address. The agent is told to prioritize by impact, with the direction: "Focus on changes that would have changed the outcome."